**Q: Which compaction trigger keeps Claude Haiku 5.5 out of long context pricing?**

A trigger of 90,000 tokens did so in Anthropic's October 21, 2026 test. Claude Haiku 5.5 has higher prices for prompts over 100,000 tokens, and the trigger is the prompt size at which Messages API threshold compaction summarizes the conversation. Each test session had 45 requests, a 5,000-token system prompt, and 10,000 tokens of filler text per user turn. At 90,000, the largest prompt held 97,269 tokens, so every prompt stayed under the line. The default trigger of 150,000 did not: 15 of each session's 45 replies and all 3 summaries had prompts over 100,000 tokens. Prompts overshot the trigger by up to 7,269 tokens with that turn size, so check the margin against your own turns.